Priya manages developer tooling for a logistics company and is about to give forty engineers Claude Code through the company's Azure account. In her pilot, she typed `opus` as the model and assumed everyone would get the newest release that the team had deployed.

That assumption is unsafe on Microsoft Foundry. Without pinning, model aliases such as `sonnet` and `opus` resolve to Claude Code's built-in default for Microsoft Foundry. The default can lag the newest release, and it may not yet be available in the account at all.

Priya should pin specific model versions for every deployment before the rollout. Pinning means setting each model variable to the name of a deployment that exists in her resource:

```bash
export ANTHROPIC_DEFAULT_OPUS_MODEL='claude-opus-4-8'
export ANTHROPIC_DEFAULT_SONNET_MODEL='claude-sonnet-5'
```

These values assume deployments named after their model IDs.